Marcus manages a restaurant group's marketing and thinks in columns and cards. Reading a plain text list tells him little, and he would also like to check what his assistant has picked up about his team.

The productivity plugin from Anthropic's knowledge-work-plugins repository includes a visual dashboard that covers both needs. It is a local HTML file that gives a board view of tasks and a live view of what Claude knows about the user's workplace.

Marcus can edit from the board or from the file, and the two stay in sync, so he does not have to enter a change twice. To see it, he runs the plugin's `/start` command, which opens the dashboard. In the README's example workflow, that command creates dashboard.html and opens it in the browser.